Wanting less configuration, the developer of a hardware store's DIY advice assistant lets the API choose what to cache on the priming call sent after each deploy. The first shopper still waits as long as before.

That priming call is a Claude API pre-warm: a `max_tokens: 0` request that writes the prompt cache and produces no output. Top-level automatic caching is the wrong setting for it, because it would key the cache to the placeholder user message, which real shoppers never send.

An explicit `cache_control` marker fixes this. It belongs on the last block that the pre-warm shares with real requests, meaning the system prompt or the tool definitions. Tools render before the system prompt, so marking the last system block caches both together:

```json
"system": [
  {"type": "text", "text": "<large shared prompt>", "cache_control": {"type": "ephemeral"}}
]
```